A tool's described capability is the test for whether a supported model such as `claude-opus-5-5` calls that tool on a Model Context Protocol (MCP) server attached through the beta MCP connector. When the user's request maps to the capability, the call is made. "Search Jira for open bugs" maps explicitly. "What's blocking the release?" maps implicitly when a Jira server is attached to the Messages API request.